An engineer at a podcast studio has received Zoom's notice that an interview recording is ready and now needs to fetch the actual audio and video files from code. The Recording Download Pipeline examples in the partner-built Zoom plugin (anthropics/knowledge-work-plugins) use the same axios request for both S3 and GCS:

```javascript
const response = await axios({
  method: 'GET',
  url: file.download_url,
  headers: { 'Authorization': `Bearer ${accessToken}` },
  responseType: 'stream'
});
```

Here `file` is one entry from the `recording_files` list in the `recording.completed` webhook. The GET goes to its `download_url`, the access token travels in an `Authorization` bearer header, and `responseType: 'stream'` makes `response.data` a stream that can be passed to an upload. Each file object also has `file_type`, `file_extension` and `recording_start`, which the examples use for naming and metadata.